Lookup-by-name search on Claude Enterprise is how a user finds an item such as a project, an artifact, or a member by typing its name. These search boxes send what is typed in the request URL, on the web and in the apps alike. When the organization has a customer-managed encryption key (CMEK), the typed terms are an exception to its coverage: they might be recorded in logs that the key doesn't encrypt. The search panel in the mobile apps' side menu is among these boxes.